The tres-asset-balance-validation skill, from the TRES Finance plugin for Claude Code, translates DeBank's `chain` IDs into TRES platforms with this mapping when it matches balances:

| DeBank `chain` | TRES platform |
|---|---|
| `eth` | ETHEREUM |
| `arb` | ARBITRUM |
| `op` | OPTIMISM |
| `matic` | POLYGON |
| `base` | BASE |
| `bsc` | BNB (Binance) |
| `avax` | AVALANCHE |
| `ftm` | FANTOM |
| `xdai` | GNOSIS |
| `era` | ZKSYNC |
| `celo` | CELO |
| `linea` | LINEA |
| `scrl` | SCROLL |
| `mnt` | MOONBEAM |